**Design note: the accounts table for an app that accepts Claude sign-ins**

A hiking-route website is adding signing in with Claude, a Beta Service whose endpoints, parameters and behavior can change. This note records how four platform rules shape the site's own account records.

**Lookup or insert on every login.** The login page gets a Claude sign-in button. A click sends the visitor to Claude, and the site exchanges the code that returns for an ID token, a signed token that holds the details the visitor approved. The site then finds the matching account or creates one, so a single code path handles both outcomes.

**No assumption of an organization.** The site requests only the account identifier, email address and name. For such a sign-in, the visitor doesn't need a Claude organization. The exception is an app limited to the developer's organization, which this public site is not.

**More than one login method per account.** Claude cannot be an account's only way in. Some people in Claude Enterprise organizations can't sign in with Claude, and having signed up that way in the past does not exempt them. Login methods therefore live in a separate table, and each account has at least one that is not Claude.

**Connection state, only if needed.** New ID tokens after the first sign-in require asking for offline access. A typical reason is checking that the user's access hasn't ended. Signing in with offline access creates a sign-in connection, which either the site or the user can end. The first release makes no later checks, so it skips offline access and tracks no connection. A release that adds it will need to record whether each connection is still active.